Mei is writing the settings file for running Claude agent sessions on Google Kubernetes Engine, and she is not sure whether name resolution or the add-on's API version needs her attention.

The `cma-sandboxes` Helm chart for Claude Managed Agents self-hosted sandboxes has GKE settings for both. `gke.dns` describes how the cluster serves DNS and is `kubeDns` unless changed. A cluster on Cloud DNS for GKE, the Autopilot default, sets `gke.dns: cloudDns`. A Standard cluster on kube-dns that runs NodeLocal DNSCache sets `gke.dns: nodeLocalCache`, which Helm refuses without `gke.kubeDnsUpstreamIP`.

`gke.sandboxAPIVersion` selects the API version of the Agent Sandbox add-on, the controller that manages the sandbox pods. It is `auto` unless Mei names `v1alpha1` or `v1beta1`. The add-on serves one or both by GKE version, and the chart asks the cluster. Helm refuses `cloudDns`, `nodeLocalCache` or a named API version on any platform other than `gke`.